**The per-project tag limit**

The per-project limit for project tags, a beta feature of the Claude Admin API, is 16. It is measured on the tags that the project holds after a request. A tag whose tag key is archived is included in that count like any other tag. Archiving a key doesn't lock its value onto the project, though: the Admin API can still remove the value of an archived tag key from a project.